**Letting Claude plan, assign, and supervise in Claude Code**

When you would rather not divide a project yourself, Claude Code can have Claude break it up, hand the parts to workers, and keep those workers synchronized. Several sessions run under a lead, send messages to one another, and coordinate through a shared task list, which requires that they have the Task tools. This arrangement is called agent teams. Because it is experimental, it is off by default.